A man who runs a cleaning service with crews at three sites wants Claude to build a staff roster from his payroll system, showing where each person works, where they live and when they were born. With Anthropic's small-business plugin, only part of that can go on the roster. The plugin's shared personal-data file, small-business/shared/personal-data.md, says that dates of birth are never reproduced in any output, and neither are the home addresses of employees and contractors. A spreadsheet counts as an output, as do chat and a Notion page. The file adds that "a work location is fine," so the roster can show which site each cleaner is assigned to. The birth dates and home addresses stay in the payroll system.